`org_product_data_deletion_requested` is a Compliance API activity type recording that deletion of a product's data was requested for all members of the organization. Two other data-deletion types in the `GET /v1/compliance/activities` feed concern synchronized files. `org_sync_deleting_synchronized_files_started` means the organization started deleting synchronized files, and `org_sync_synchronized_files_deleted` means those files were deleted.